**Q: Our remote MCP server exposes dozens of tools. Must I write a rule for every one in the Claude Desktop on 3P configuration window?**

Not on Claude Desktop 19.28495.1 or later. In the in-app configuration window, **Test this connection** sorts a remote managed server's tools into **Read-only tools**, **Write/delete tools**, and **Other tools**, following how the server itself marks them. Pick **allow**, **ask**, or **blocked** beside a group, and the window writes a row in the entry's `toolPolicy` (its per-tool rules) for every tool in that group. Keep in mind that rows are written only for the tools the server lists at that moment, so a tool that appears later doesn't get a row from that earlier choice.